**`OTEL_RESOURCE_ATTRIBUTES` locations that Desktop SSH sessions don't read**

`OTEL_RESOURCE_ATTRIBUTES` can name a remote machine in Claude Code telemetry, but two locations fail for Claude Desktop SSH sessions. A value set on the computer that runs Desktop isn't passed to the SSH session. A value exported in `/etc/profile`, or in any other file that only login shells read, is also missed, because Desktop doesn't start Claude Code through a login shell; that name arrives only when `claude` runs from a login shell. Set the variable under `env` in the managed settings file on the remote machine instead.